**`CLAUDE_CODE_PLUGIN_PREFER_HTTPS` in Claude Code**

`CLAUDE_CODE_PLUGIN_PREFER_HTTPS` is an environment variable that Claude Code 2.1.141 added on May 13, 2026. It made Claude Code clone GitHub plugin sources over HTTPS instead of SSH, and it was meant for environments that lack a GitHub SSH key. Version 2.1.144 (May 19, 2026) later made adding and updating plugin marketplaces respect it too.